**Why a verifier tries more than one entry per event**

For a given Access Transparency event, a verifier may rebuild several candidate log entries and accept the event if the inclusion proof fits any one. It works this way because the transparency log (beta) can hold entries in more than one format, each committing to its own set of fields. You don't record which format an entry uses, but your `axt-verify` release has to handle the newest one your log writes. The format is given by the entry's first byte, known as the leaf version.